Scoped access, network egress controls, SIEM-routed telemetry and admin-paced rollout are four controls that Anthropic calls governance primitives. Its point is that such controls can be shipped together with the agentic capabilities that they govern. To illustrate this, Anthropic Deputy CISO Jason Clinton uses Claude Cowork as one example in the on-demand webinar "Secure the Advantage: A CISO's Guide to Agentic AI".